`fastModePerSessionOptIn` in Claude Code leaves a user's saved fast mode preference in place. While the setting is `true`, every session begins with fast mode off and the user enables it with `/fast`. Removing the setting brings back the default: on the Anthropic API, fast mode turned on in an interactive session persists across sessions on a supported model, and on Fable 5.2 only if it was turned on while using Fable 5.2.